Hannah has write access to a robotics simulator and wants the automated review to count on a contribution that came from a stranger's fork. She had been about to copy the branch into the main repository by hand.

Claude Approvals has a direct route, called vouching for a commit. It applies outside observe mode, the mode in which the check ends neutral with a title starting **(observe mode)**. Hannah first reads the change. Then she posts a new comment on the pull request containing `@claude approvals rerun` and the latest commit's full SHA, as the comment's only text:

```
@claude approvals rerun 3f9c2a7e5b1d48c6a0e2f7b94d13c58a6e0b7f21
```

Classifiers such as Code Review can then run for that commit, and the runs are billed. A 😕 reaction on her comment means that the command wasn't carried out in full. The same command from a GitHub App's bot account doesn't vouch for a fork's commit.